# Worked example: reading the prompt cache line in Claude Code

In Claude Code v2.1.251 or later, the Session block of `/usage` gains a `Prompt cache (main)` line once the main conversation has received its first API response. Suppose it reads:

```text
Prompt cache (main):   14 requests · 91% of input tokens from cache · 2 misses (last 6m 10s ago, 310.2k tokens re-cached) · 1 expected rebuild (compaction or tool-result clearing) · warm (1h TTL, last activity 40s ago)
```

**`14 requests · 91% of input tokens from cache`.** The main conversation made 14 requests, and the cache served 91% of their input tokens. Subagents are not part of these counts.

**`2 misses`.** Two requests re-processed content that the cache already held. The latest happened 6m 10s ago, and the missed requests wrote 310.2k tokens back to the cache. From v2.1.260, the line also names a probable reason for the last miss when Claude Code can identify one, such as `likely cause: tool definitions changed`.

**`1 expected rebuild`.** One further request re-processed cached content, but Claude Code had itself just rewritten the conversation, either by compaction or by clearing old tool results from context. Such a case is tallied as an expected rebuild and not as a miss. Until one has occurred, this part is absent.

**`warm (1h TTL, last activity 40s ago)`.** The cached prefix is still inside its cache lifetime, and the TTL (time to live) in effect is one hour. A cold cache shows how long the session has been idle. If no response has reported cache tokens, the line ends with `no prompt caching reported by the API`.

Running `/clear` resets this line along with the rest of the Session block.